Keeping a product simple and avoiding much of the complexity of a RAG pipeline was the result one startup attributed to taking inspiration from Anthropic's file-versus-embedding approach. The same company watched Claude Code's harness let users work in parallel and brought some of those concepts into its own interface. Both claims were made by Chris about Omni, and they appear under the "Prototype, dogfood, productionize" rule of "The Claude Code guide for startups," dated August 20, 2026.